**What if I give Claude my own "run code" tool and execute whatever it writes in my app? Is that a known approach, and what are the downsides?**

That approach is called client-side direct execution, one way to implement programmatic tool calling (Claude writing code that calls your tools) on your own infrastructure. You provide Claude with a code execution tool and describe which functions exist in that environment. When Claude calls the tool with code, your application runs it locally, where those functions are defined.

It requires minimal re-architecting of your application and leaves you full control over the environment and the instructions. The downsides concern security: untrusted code runs outside any sandbox, and tool calls can be vectors for code injection.